`-m, --message <msg>` sets the annotation message on the git tag that `claude plugin tag` creates for a Claude Code plugin release. Inside the message, `%s` stands for the plugin's version. When you leave the flag out, the message is `<name> <version>`, the plugin name followed by its version. For a plugin at version 1.0.0, this command produces the annotation `Release 1.0.0`:

```bash
claude plugin tag plugins/formatter --message "Release %s"
```